A DevOps engineer named Tomas is writing an onboarding script. For every new team, he wants the script to set up a home for that team's Plugins, link it to the team's Git repository, and remove it when the team disbands. He is looking through the Claude API for the calls that do this.

Those three steps do not happen through the Plugins API. Plugin marketplaces, the places where Plugins live, are created, connected to a repository and deleted in claude.ai. His onboarding checklist therefore needs a step in claude.ai for each of those actions.

His script can still check the outcome. `GET /v1/organizations/plugin_marketplaces` (List Plugin Marketplaces) lists the marketplaces newest first, and each entry's `source` shows whether it is synchronized from a repository. The Plugins API is limited to Claude Enterprise organizations, excluding those with HIPAA readiness enabled, and is unavailable to Claude Platform (Claude Console) organizations.